Claude Haiku 4.5 accepts several Claude API request features that Claude Haiku 5.5 answers with a 400. `budget_tokens` and assistant prefill work on Claude Haiku 4.5 under every API version, and the sampling parameters work there only on `2023-06-01`. Claude Haiku 5.5 rejects `thinking: {type: "enabled", budget_tokens: N}`, prefill, any `top_k`, and a `temperature` or `top_p` that isn't the default. API version `2026-10-21` tightens this further: Claude Haiku 5.5 then rejects `temperature`, `top_p` and `top_k` at any value.